**`#[tool_router]` and `#[tool]` in a Rust MCP server**

`#[tool_router]` is a macro for Rust Model Context Protocol (MCP) servers built on the `rmcp` crate. Placed on the server's `impl` block, it generates the tool routing logic automatically. Its companion, the `#[tool]` attribute, marks an individual method as an MCP tool, meaning a function that the LLM can call with user approval. The weather server in the MCP tutorial (revision 2026-07-28) uses both, with `#[tool(...)]` on `get_alerts` and `get_forecast`:

```rust
#[derive(Clone)]
pub struct Weather {
    tool_router: ToolRouter<Weather>,
}

#[tool_router(router = tool_router)]
impl Weather {
    fn new() -> Self {
        Self {
            tool_router: Self::tool_router(),
        }
    }

    // methods marked with #[tool(...)] go here
}
```